The Zoho Sign MCP connector, which its Claude marketplace listing describes as letting AI assistants manage electronic signatures in natural language, lists four tools:

- `ZohoMCP_executeTool`
- `ZohoMCP_getFeatures`
- `ZohoMCP_getSchema`
- `ZohoMCP_listTools`

Every one of the four names begins with the prefix `ZohoMCP_`, followed by a short camel-case action name.